A 24-hour window for undoing applies to the notes, reminders and marks left through one Claude plugin for Chilean public procurement. A different safeguard covers emails, decisions, bid lines and quotes: the plugin prepares them, and the user confirms them in the Masnet product. Both kinds of action require the user's authorization. This arrangement belongs to the Masnet plugin in the Claude marketplace.